**Q: I saw that Anthropic has an email address that takes content removal submissions. As a private user, is that where I send my takedown request?**

No. The email address you saw is Anthropic's designated point of contact for authorities and regulators, and the removal submissions it accepts are governmental ones. It is also reserved for government authorities and regulators seeking a contact and for official requests for information or documentation. User requests for content removal go through a separate route, Anthropic's Illegal Content Reporting mechanisms. The Claude Help Center article "Point of Contact for Authorities and Regulators" points users to those mechanisms under its "Illegal Content Reporting" heading.